Slack OAuth renewal details for a Claude Managed Agents (beta) vault credential fit in one PHP array. The endpoint URL goes under `token_endpoint`, the two scopes share a single space-separated `scope` string, and the client secret sits one level deeper under `token_endpoint_auth`, with the type `client_secret_post`. A vault stores MCP (Model Context Protocol) server credentials, and this array becomes the value of the `refresh` key inside the `auth` of an `mcp_oauth` credential.

```php
$refresh = [
    'token_endpoint' => 'https://slack.com/api/oauth.v2.access',
    'client_id' => '1234567890.0987654321',
    'scope' => 'channels:read chat:write',
    'refresh_token' => 'xoxe-1-...',
    'token_endpoint_auth' => ['type' => 'client_secret_post', 'client_secret' => 'abc123...'],
];
```